**Q: So I asked Claude why my sandboxed command in Claude Code couldn't reach a host, and it came back with `only managed settings can add it`. I've tried my user settings and my project settings. Is there some other file I'm missing?**

There is no file of your own that fixes this one. The message is a reason given by the sandbox network proxy when it refuses a host under Bash sandboxing, and it means the host has to be added to managed settings. Admins edit managed settings, so an admin needs to add the host.

Send your admin the host name and the reason text. The usual fix for a blocked host, adding it to `sandbox.network.allowedDomains` yourself, does not settle this case.